**An approval prompt that closes Claude Code when declined**

A developer whose Claude Code version is below v2.1.340 may be asked to approve a new environment variable after an administrator changes a Claude apps gateway policy. Refusing that prompt causes Claude Code to exit. The prompt comes from a policy whose `env` block now holds the entry below, which administrators add while preparing to turn on `require_loaded_settings` and reject most programs other than Claude Code. The variable being approved is `CLAUDE_CODE_GATEWAY_HINT_HEADERS`:

```yaml
CLAUDE_CODE_GATEWAY_HINT_HEADERS: "1"
```